Triage takes time, and so do prioritization, patch testing, and handoffs between teams. For that reason, Anthropic argued on May 21, 2026, much of the exposure from vulnerabilities sits in the period after a flaw is found and before it is fixed. Anthropic called the work of shortening that period "closing the gap between finding and fixing", one of three areas in which its partners were applying Claude Opus.